Members who got a company-built extension from the directory are offered a newer release the next time they open Claude Desktop, which downloads it and asks whether they want it. To make that happen on a Team or Enterprise plan, an administrator prepares a file whose `manifest.json` keeps `name` unchanged and raises `version`. The administrator then goes to **Organization settings > Connectors**, opens the three-dot menu for that extension, and chooses **Upload new version**.